Receiving the sign-in callback on the person's own machine is possible for desktop and CLI apps built on signing in with Claude, in beta, whichever client type they are. The host can be `127.0.0.1`, `[::1]` or `localhost`. If the listening port varies between runs, the developer registers `*` as the port, as in `http://localhost:*/callback`, and puts the actual port number in `redirect_uri`. These are known as local redirect URIs.